**Same goal, opposite requests: note summaries from Claude Sonnet 5.5**

A shared request builder that always attaches `display` will break on one of Claude Sonnet 5.5's thinking modes. When the model runs without up-front thinking, summaries of its progress notes arrive in the `thinking` blocks by default, and every `thinking` field other than `type` causes a 400 error. That mode is `between_tools`. Under adaptive thinking the summaries must be asked for: set `display: "updates"` and list the `thinking-display-updates-2026-08-18` beta in the `anthropic-beta` header. Branch on the thinking type before adding the field.